Limiting Claude to the write access that a particular use case calls for is the stated aim of one rule for working with RainFocus event data. Under that rule, write actions are switched on one tool at a time, and the person who does so is the organization's RainFocus admin. This is how the RainFocus connector in the Claude marketplace treats write actions.